**Q: Server created, tools added. How do I start it on stdio in Go?**

Call `Run` on the server with a context and the stdio transport from the Model Context Protocol (MCP) Go SDK:

```go
if err := server.Run(context.Background(), &mcp.StdioTransport{}); err != nil {
	log.Fatal(err)
}
```

`server` is the value from `mcp.NewServer`, and this block goes at the end of `main`, after the `mcp.AddTool` calls. If `Run` returns an error, `log.Fatal` reports it.

A stdio server must never write to standard output, because that corrupts the JSON-RPC messages and breaks the server. Avoid `fmt.Println()` and `fmt.Printf()`. For logging, use `log.Println()`, which defaults to stderr, or write to stderr explicitly with `fmt.Fprintf(os.Stderr, ...)`.